**Do tool definitions need to be sent again after a pause?**

They do. For the rest of the turn, Claude and its running script can use the definitions that arrive on the continuation request, so a custom tool such as `query_database` should be included again. The paused script also depends on one specific entry, `{"type": "code_execution_20260120", "name": "code_execution"}`, and cannot pick up where it stopped if that entry is gone. Both points concern the `tools` parameter in programmatic tool calling, the Claude API feature that lets Claude call tools from code with code execution tool version `code_execution_20260120` or later. Resend the original array.